A developer maintains an older meeting-room booking bot on Claude Sonnet 4, through Claude Models on Google Cloud (Google managed). He wants to make the bot always call its calendar function and wonders how much fixed overhead that adds.

Requiring a call is done with `tool_choice`, and that setting affects the tool use system prompt, which the Claude API automatically includes when `tools` is used. On Claude Sonnet 4, Claude Opus 4 and Claude Opus 4.1, the prompt is 313 tokens for `auto` or `none` and 315 tokens for `any` or `tool`, assuming at least one tool. His change adds 2 system prompt tokens per request.

All three models are retired with exceptions. Claude Sonnet 4 and Claude Opus 4 remain on Claude Models on Google Cloud (Google managed), and Claude Opus 4.1 remains there and on Bedrock.